Seeing `cmek_key_unreachable` in a Messages API error on Claude Platform means that the key management service holding the workspace's customer-managed key (CMEK) can't be reached. The CMEK is your own encryption key, stored in AWS KMS, Google Cloud KMS, or Azure Key Vault. The status is 503, and you can retry the request. The error may show up late, since requests can keep succeeding for up to an hour before they start failing.